**`block.input` and `image_index` in the manual zoom loop**

`block.input` holds a Claude tool call's arguments, which arrive as a dict. The Claude Cookbook's manual Python zoom loop copies it, pops the optional `image_index` (default 0), and checks the range. An invalid index produces an error text result. A valid one leads to `handle_zoom`, which crops and magnifies. `originals` lists the full-resolution images and `views` their pre-resized copies.

```python
inputs = dict(cast(Mapping[str, Any], block.input))
image_index = inputs.pop("image_index", 0)
if not 0 <= image_index < len(originals):
    result = [
        {"type": "text", "text": f"Error: image_index {image_index} is out of range"}
    ]
else:
    result = handle_zoom(originals[image_index], views[image_index].size, **inputs)
```